**Connecting a server that has no dynamic client registration**

An IT team may hold a pre-registered OAuth client ID for a remote MCP server and find nowhere to enter it in the `mcp_servers` key of the Claude Office add-ins on a third-party platform. No such field exists. The alternative for that server is a static credential in `headers`:

```json
{
  "url": "https://tools.example.com/mcp",
  "label": "Internal tools",
  "headers": { "X-Api-Key": "sk-tools-xxxxx" }
}
```

OAuth sign-in itself depends on open registration, meaning that the metadata includes a `registration_endpoint` accepting RFC 7591 dynamic client registration for a secretless public client.